Who sets the amount of thinking when a request goes to Claude Fable 5? The model does, with the effort parameter serving as the developer's means of steering it. Earlier Claude models offer a manual alternative through `budget_tokens`, known as extended thinking. The arrangement in which the model chooses is called adaptive thinking, and for Claude Fable 5 it is always on.